OpenRouter is the customer Anthropic spotlighted in its November 14, 2025 announcement of structured outputs on the Claude Developer Platform. According to that announcement, OpenRouter provides more than 4 million developers with access to all major AI models through a single, unified interface. The announcement quoted OpenRouter's COO, Chris Clark, on the value of the feature for agent workflows.